**"Today's speed" and "What was assumed"**

"Today's speed" and "What was assumed" are two parts of a Claude API latency report that anchor its numbers. The first gives the workload's current speed from logs, or reads "not measured yet"; a timed run measures that speed beside each change. The second records the assumptions, among them scope, the wait and percentile, quality bar, cost limit, platform, and where and when the baseline was measured.